**Who a Claude API rate limit belongs to**

A developer asking what a Claude API rate limit is attached to should look at the organization, since that is the level at which Anthropic sets these limits. The numbers themselves come from a tier system: an organization is in a particular tier, and that tier defines its rate limits. These levels are called usage tiers, and the Claude Console shows which one an organization currently has.